A backend developer at a travel startup knows that any service inside the company network can call any other and reach the open internet. The team is also about to deploy an AI agent there. She wants one hacked container to stay a small problem.

Anthropic's advice for limiting the blast radius, meaning how far an intruder can go, appears in Michael Moore's "Seven security projects for defenders to start now" (December 2026). Anthropic recommends authenticating and authorizing every request between services as if it came from the internet. Services should be isolated by workload identity, with network segmentation as a backstop. Egress, or outbound traffic, should be denied by default so that a compromised host has few places to send data.

The new agent gets no exemption. Moore says deployed agents should meet the same standard, with their own identities, narrow permissions, and a sandbox.